**Which PHP SDK release first supported Claude Managed Agents?**

A PHP project that works with Claude Managed Agents through Anthropic's SDK depends on support that arrived on 2026-04-08. The release that delivered it was 0.12.0 of `anthropic-sdk-php`, the Anthropic PHP SDK. It came one day after 0.11.0, which introduced a Bedrock Mantle client, and one day before 0.13.0, which added the beta advisor tool.